Code Mode in Claude Code, where code makes tool calls, became usable alongside OpenTelemetry in version 2.1.329. It can be turned on while OpenTelemetry events and metrics are enabled, and each tool call the code makes sends its events. Tracing is the exception: it still keeps Code Mode off. The release also changed Code Mode to start when telemetry, nonessential traffic or feature flags are turned off, and an administrator can keep it off in managed settings.